**Questions and Answers: Where Features Live in Claude's New Look**

These answers cover the new look, a beta layout for Claude on the web and Claude Desktop. Its rollout is gradual, on Free, Pro, Max, and Ultra plans; Team and Enterprise plans are excluded.

**Where did templates go?**
Hover over "New chat" in the sidebar and click the arrow, or "Create" if that is what you see. That control also starts a project, doc, deck, or design, whereas "New chat" itself starts a chat. Templates have a second route through New in Library.

**What is Library?**
It is the sidebar entry that lists your chats, older ones included, and your artifacts, organized by day. For artifacts, follow Library > Type > Artifacts > All types. A chat inside a project is found by opening the project, and Projects in the sidebar lists them all.

**How do I share a chat or see what I've shared?**
Share in the upper right corner, or "···" beside the chat's title, both shares and unshares. The list of shared chats is at Library > Anyone > Shared by you.

**Where are archived chats?**
If you have any, go to Library > filter icon > Status > Archived.

**Where are connectors, plugins, and skills?**
All three are in Explore, along with other features on your plan. Scheduled tasks, for paid plans, are under Explore > Scheduled.

**How do I search?**
Use Search at the bottom of the sidebar, or press Cmd+K (Ctrl+K on Windows and Linux).